An engineer at a company that builds a cybersecurity analysis product already uses Claude Fable 5.1. A colleague mentions Claude Mythos 5.1, and she wants to know how it differs, what it would cost and how her organization could get it.

Claude Mythos 5.1 offers the same capabilities as Claude Fable 5.1 and shares its specifications and pricing, which include a 1M-token context window and $10 / $50 per million input / output tokens. Access is restricted: Claude Mythos 5.1 is offered only to organizations verified through Anthropic's verification programs, one of which is the Cyber Verification Program. Her company has two ways to request access. It can apply to the program that covers its use case, or it can contact its Anthropic, AWS, or Google Cloud account team.